**Q: I have a chat ID and a compliance API key. What's the quickest way to pull that chat's messages from the command line?**

Send a GET request to the Get chat messages endpoint of Anthropic's Compliance API, `/v1/compliance/apps/chats/{claude_chat_id}/messages`. This curl call does it:

```bash
curl https://api.anthropic.com/v1/compliance/apps/chats/$CLAUDE_CHAT_ID/messages \
    -H 'anthropic-version: 2026-10-21' \
    -H "Authorization: Bearer $ANTHROPIC_COMPLIANCE_API_KEY"
```

Set `CLAUDE_CHAT_ID` to the chat's tagged ID, which looks like `claude_chat_abc123`. The compliance API key goes in the `Authorization` header as a Bearer token, and the `anthropic-version` header here is `2026-10-21`. The response holds the chat's message history and file metadata. This call sends no `limit`, so the full result set arrives in one response, with the oldest message first.